A person who searches Claude on the web or Claude Desktop for a control over sharing voice audio won't find one. Nothing needs to be turned off there, since recordings from voice mode or dictation on those platforms aren't kept by Anthropic. The control currently exists only in Claude for iOS and Android, for Free, Pro, Max, and Ultra plans, as the setting named "Allow us to use your voice data."